You've configured the network's HTTP forward proxy, yet the `doctor` report from your Claude Enterprise MCP tunnel client doesn't name it on a `path` line for one `relay.anthropic.com` hostname. The repair has three parts: give the tunnel client the proxy's address, take out whatever `NO_PROXY` entry matches that hostname, and apply the change before testing again. On Helm, the place for the address is `tunnel.client.extraEnv`.